**Decision Guide: Which Part of the Bio Research Plugin Fits the Task?**

The Bio Research plugin for Claude supports several kinds of life sciences work. Its common workflows include clinical trial design, drug discovery research, literature review, sequencing pipelines and single-cell analysis. This guide covers the information-gathering and translational tasks, matching each need to a capability.

**If you need to survey published and unpublished research,** search PubMed and preprint servers for biomedical literature, and access journal articles through the same plugin.

**If you are investigating drug targets,** explore the drug target databases that Bio Research connects to.

**When the question is which trials are on record,** browse clinical trial registries without leaving the plugin.

**If you are designing a trial of your own,** have Bio Research generate a clinical trial protocol. Its marketplace listing describes these protocols as FDA/NIH-compliant, referring to the US Food and Drug Administration and the National Institutes of Health.

**When you have not yet settled on what to study,** apply the plugin's systematic framework for research problem selection.

**If your starting point is a file written by a lab instrument,** convert it to Allotrope Simple Model format. The conversion supports 40+ instrument types.

Two of these choices involve clinical trials and are easy to confuse. Browsing registries is a way to look trials up, while protocol generation is translational work that produces a new document.